**Why doesn't my Claude Code rule `Bash(git log * main)` match plain `git log main`?**

The `*` here is in the middle, standing in for text between `git log` and `main`, and `git log main` has nothing in that position. Claude Code matches these commands with that rule:

- `git log --oneline main`
- `git log -5 main`
- `git log --output=<file> main`

It doesn't match `git log main`, and it doesn't match `git push origin main`, because everything before the first `*` must appear as written and `push` isn't `log`. The allowance that lets a wildcard rule also match the bare command applies to a trailing `*`, not a middle one. Note the third match as well: the wildcard accepts any option, `--output=<file>` included.